After a morning spent analyzing survey results in the Claude desktop app, Hannah opened her terminal to fix a script and soon saw a warning that she was nearing a usage limit. She had barely written any code, so the message seemed wrong to her.

The warning is accurate. On Pro, Max, and Ultra plans, usage limits are shared across Claude and Claude Code, so all activity in both tools counts against the same limits. Her morning of analysis in the Claude app drew on the allocation that Claude Code also uses. Warning messages appear as a subscriber approaches any limit, to help with monitoring usage.

To check how much of her plan's allocation remains, Hannah runs this command in Claude Code:

```
/status
```